For a Claude Managed Agents session to run on one exact agent configuration, reproducibly, the reference must name that configuration's number. Otherwise the session picks up the newest configuration available at the moment it is created, which is what a plain string ID such as `agent="agent_abc123"` gives. The number goes in the optional `version` key of the agent object, shown here through the Python SDK's beta client:

```python
session = client.beta.sessions.create(
    agent={"type": "agent", "id": agent.id, "version": agent.version},
    environment_id=environment_id,
)
```